**Q: How should I name a matter in ai-governance-legal, and can I recycle the name of one I already closed?**

The name is called a slug, and the matter-workspace skill in Anthropic's claude-for-legal repository uses lowercase letters with hyphens. Its own examples are `acme-msa-2026`, `zenith-renewal` and `vendor-xyz-nda`.

```
/ai-governance-legal:matter-workspace new acme-msa-2026
```

As for recycling, the first step of `new <slug>` is to confirm that the slug is not already present in `matters/<slug>/` or in `matters/_archived/<slug>/`, the folder for closed matters. If it turns up in either place, the skill tells Claude to ask you for a different slug. A closed matter's name therefore counts as taken when you create a new one.